Redirect URIs on a Sign in with Claude OAuth app (beta) are the addresses that the browser returns to after sign-in. At the time you publish, they may be on a domain other than the homepage's, including one you haven't proven, such as an authentication vendor's. The rule tightens once the app is live. From then on, adding a URI that isn't on `localhost`, `127.0.0.1`, or `[::1]` requires both the new URI and the homepage to be on a proven domain.